Code that reads a reply from the Claude Messages API finds the text inside an array of blocks named `content`, for example:

```json
"content": [{"type": "text", "text": "Hello!"}]
```

Token counts appear as `input_tokens` and `output_tokens` under `usage`. The reason the response ended, such as `end_turn` or `max_tokens`, is in `stop_reason`, next to `stop_sequence`. The remaining fields are an `id` that looks like `msg_...`, the `model`, `role: "assistant"` and `type: "message"`. Together they make up the message object that the API returns.